**Q: I heard the agent skill in plugin-dev comes with complete sample agents and a script for checking agents. True?**

That is accurate. The agent-development skill in Anthropic's plugin-dev toolkit for Claude Code plugins includes 2 examples. One is complete-agent-examples, which holds 4 full agents, and the other is agent-creation-prompt, for the AI-assisted workflow. It has 1 utility script, `validate-agent.sh`. There are also 3 reference docs: agent-creation-system-prompt, which comes from Claude Code; system-prompt-design, at about 4,000 words; and triggering-examples, at about 2,500 words. All of these accompany the skill's core SKILL.md file.